**Q: A friend who runs a shop told me that what a contract leaves out can hurt a small company more than a bad clause it includes. Does Anthropic's Small Business plugin take that view?**

Yes, its contract-review skill does. The skill's gotchas file says that for SMBs (small and medium businesses) the absence of standard protections is often more dangerous than an unfavorable clause. It names three such protections: a liability cap, a change order process and a consequential damages waiver. The file's reasoning is that when a contract is silent, the default legal position fills the gap, and usually does so in the counterparty's favor. Note the qualifiers "often" and "usually". The plugin's README also says that it does not provide legal advice and that outputs should be reviewed before use.